**`client.Beta.UserProfiles.EligibilityLists` (Anthropic Go SDK, beta)**

`client.Beta.UserProfiles.EligibilityLists` has three beta methods in the Anthropic Go SDK, and all of them send GET requests. `List` calls /v1/user_profiles/eligibility_lists. `Get` calls /v1/user_profiles/eligibility_lists/{eligibility_list_id}. `Download` calls /v1/user_profiles/eligibility_lists/{eligibility_list_id}/content and is the only one returning a raw `*http.Response`. `Get` and `Download` need an `eligibilityListID`, while `List` takes no ID argument.

```go
client.Beta.UserProfiles.EligibilityLists.List(ctx context.Context, params anthropic.BetaUserProfileEligibilityListListParams) (*pagination.PageCursor[anthropic.BetaEligibilityList], error)
client.Beta.UserProfiles.EligibilityLists.Get(ctx context.Context, eligibilityListID string, query anthropic.BetaUserProfileEligibilityListGetParams) (*anthropic.BetaEligibilityList, error)
client.Beta.UserProfiles.EligibilityLists.Download(ctx context.Context, eligibilityListID string, query anthropic.BetaUserProfileEligibilityListDownloadParams) (*http.Response, error)
```